Check the model ID first when a project depends on continuing a turn after a pause. The qualifying choices are `claude-mythos-5-2`, `claude-mythos-5-1`, `claude-mythos-5`, `claude-fable-5-2`, `claude-fable-5-1`, `claude-fable-5`, `claude-opus-5-6`, `claude-opus-5-5`, `claude-opus-5`, `claude-opus-4-8`, `claude-sonnet-5-6`, `claude-sonnet-5-5`, `claude-sonnet-5` and `claude-haiku-5-5`. That is three Mythos, three Fable, four Opus, three Sonnet and one Haiku model, fourteen in total, and together they form the supported list for Claude's Resumable Messages beta.